# Code review: a Managed Agents update that changes more than intended

This Python SDK call updates an agent in Claude Managed Agents (beta). Before the call, the agent runs `claude-opus-5-6` with `effort` at `high` and `inference_geo` pinned to `"us"`, and its `tools` array holds the pre-built toolset plus one custom tool with a non-default permission policy.

```python
updated = client.beta.agents.update(
    agent.id,
    version=agent.version,
    model={"id": "claude-opus-5-6"},
    description=None,
    tools=[{"type": "agent_toolset_20260401"}],
)
```

**`model`: the geo pin is lost.** A supplied `model` takes the place of the whole stored object, and fields missing from it are dropped. Since `inference_geo` is absent here, the `"us"` pin is cleared. Add `"inference_geo": "us"` to the object to keep it.

**`effort`: survives in this case.** Effort is the single exception to that replacement rule. The `id` is the same as before, so the stored `high` level stays. Had the call named a different model, the omitted `effort` would have reset to that model's default.

**`description=None`: valid.** Passing `None` (JSON `null`) clears `description`, and `system` can be cleared the same way. That option does not exist for `model` or `name`, which every agent needs; those can only be replaced.

**`tools`: the custom tool disappears.** The array fields `tools`, `mcp_servers` and `skills` are not merged. The array in the request becomes the full stored array, so the custom tool has to be listed again.

**When re-adding the custom tool,** include its `permission_policy`. Leaving that field out returns the tool to `always_allow`. If the tool list is built from a previous read of the agent, verify that the outgoing request still contains the field.

Some of these agent behaviors differ on Amazon Bedrock.